A codebase in C#, Go, or PHP can manage Claude Platform's Workload Identity Federation service accounts, issuers, and rules through its Anthropic SDK, using an `org:admin` access token. C# and Go capitalize every segment after `client`, while PHP uses arrows and lowercase first letters. Issuers and rules sit under a federation segment, and service accounts do not.

| Resource | C# and Go | PHP |
| --- | --- | --- |
| Service accounts | `client.Organization.ServiceAccounts` | `$client->organization->serviceAccounts` |
| Issuers | `client.Organization.Federation.Issuers` | `$client->organization->federation->issuers` |
| Rules | `client.Organization.Federation.Rules` | `$client->organization->federation->rules` |